Files that depend on each other in a cycle move together as one batch during a migration. To find them, the map script calculates the graph's strongly connected components and treats each one holding more than a single file as a cycle. The same script sorts files topologically, starting from those that depend on nothing else in the repository. Both results must be computed rather than decided by judgment, as Step 1 of the Claude Code Migration Kit, `prompts/01-dependency-map.md`, specifies.